On-call at an auction-house cataloging service, a developer finds ``unexpected `tool_use_id` found in `tool_result` blocks`` in the logs and has no idea which of several recent changes is to blame.

One search narrows this Messages API 400 error down. Take the rejected result's `tool_use_id` and look through the request's `messages` for a `tool_use` block with that `id`.

A match means that the call's first result was final, so the call was never async, and this second result must be dropped. No match leaves three possibilities. The ID may be wrong, in which case correct it. A message thread may contain the call; then place the result before any text in the continue request's first message. Or the messages with the call are gone; restore the call and its results from your own copy, or drop all of that call's results if there is none.